**Decision guide: one Claude Enterprise organization or several**

An organization in Claude Enterprise is the boundary that holds members, groups, settings, and data. Three questions determine how many a company should run.

**Do business units need separate contracts with Anthropic?** If so, split along contract lines and run one organization for each separate contract. Treat each as a rollout of its own, because the five rollout decisions repeat per organization. Units that only want separate cost centers on one bill don't meet this test.

**Does the company run distinct identity providers that can't be joined into one shared sign-in?** An example is one unit on Okta and another on Microsoft Entra ID. If the two can't be joined, split along identity lines: one organization per identity boundary, each configured on its own.

**Must one part of the company be walled off from another's data, by regulation or contract?** If so, split along the data-isolation line and place the boundary where the isolation requirement is. Do this only once the company's compliance owner confirms that an organization boundary satisfies the requirement.

| Answers | Result |
|---|---|
| No to all three | One organization |
| Separate contracts | One organization per contract |
| Identity providers that can't be joined | One organization per identity boundary |
| Required data isolation | A boundary at the isolation line, after compliance confirms |

Three answers of no lead to the simplest result. The company's controls live in one place, its groups handle the separation between units, and every later decision gets made a single time.